**Export and import between computers** is a Claude for Government setting that lets members export their Claude Desktop data to a zip file and import it on another computer. It is off by default and applies to Claude Desktop 6.6395.0 or later; earlier versions ignore it. To enable it, an administrator opens **Settings > Config > Product availability** in the admin portal, expands the setting, turns on its switch, and clicks **Save changes**. The zip file that members export isn't encrypted.